**Q: A friend's Claude Code sometimes shows a little note above the prompt pointing out things she might have overlooked. Mine never does. Am I missing an update or something?**

That note is from the You should know feature, and it's off until you turn it on, which is the likely reason you've never seen it. It's provided by `cc-plugin-you-should-know`, a built-in mod, meaning a plugin included with Claude Code whose code runs inside it. The mod runs a side agent, and when that agent finds something you might have missed, it shows a note above the prompt.

Search for the name in `/plugin` on the **Built-in** tab, or the **Installed** tab before v2.1.333. If you turn it on and later want the notes gone, disable it in `/plugin`.